Before lunch, an IT coordinator at a university press requested a summary of how the design team uses Claude. Now it is late afternoon, and she wants to find it and see whether it has finished.

She asked for a smart report, a beta feature for Claude Enterprise plans that Anthropic announced on September 10, 2026. These reports show the work getting done with Claude, what it costs, and where sessions run into friction, and they arrive a few hours after an admin requests them.

The place to look is the Analytics sidebar in Claude, which has an entry named Smart Reports. Picking that entry lists the reports, and finished ones are marked Ready. She opens Analytics, selects Smart Reports, and checks whether the design team's report carries the Ready label.